**Harmless question, refused anyway, in a thread that was stopped once earlier**

A tester had one Claude response stopped mid-stream. Three messages later they asked something innocent in that thread and got `stop_reason` `"refusal"` again. I thought each Messages API request was judged on its newest message.

**Answer:** Check what you're sending in `messages`. A turn that was declined by a streaming refusal affects the rest of the conversation: as long as it remains in the history, later requests to the same Claude model keep coming back refused, as your tester saw with the follow-ups.

Change your multi-turn logic so that a `"refusal"` stop reason triggers cleanup. Take the declined turn out of the history first, and only then continue the conversation with the user's next message.